**Claude Opus 4.8 is marked "legacy," so I figure it's already shut off or about to be. How do I check that for all the Claude models we use?**

Legacy doesn't mean gone. Claude Opus 4.8 has the status Active (legacy) and is still available, with retirement not sooner than May 28, 2027. Anthropic does suggest that you consider migrating to Claude Opus 5.6, the current Opus model.

To check the rest of your models, open the Claude Platform "Model deprecations" page at https://platform.claude.com/docs/en/about-claude/model-deprecations. It lists the lifecycle status and retirement commitments for every Claude model, so you can look up each one that your applications call in a single place.